A Claude account holds a user's Claude Cowork sessions and files, which go with the account to any device. Anyone who uses Claude both at work and at home, and who wants the two kept separate, should use a separate account for each. Shared logins aren't supported.